TwinMind is an AI meeting memory app that appears in the Claude marketplace under the tagline "AI notes & Memory." According to its marketplace listing, the app automatically captures and transcribes a user's meetings. It then makes everything it has recorded searchable and retrievable directly from Claude, through a TwinMind connector that the user adds to Claude.